**Q: I'm fairly new to Claude Code. I put hooks in the frontmatter of one of my project's subagents, and they never fire. There's no prompt asking me to approve anything either. What am I missing?**

The likely cause is that the exact folder isn't trusted. Before it is, Claude Code doesn't use frontmatter hooks in a project subagent, a project `@skills-dir` plugin, or `extraKnownMarketplaces` entries that come from the repository or from an `--add-dir` directory. That holds in `claude -p` and SDK sessions. It also holds in an interactive terminal session when you trusted only a parent folder, and there Claude Code offers no trust dialog for these items, which explains the silence. To trust the folder by hand, set `projects["<path>"].hasTrustDialogAccepted` to `true` in `~/.claude.json`, using the repository root as `<path>`, or the folder itself outside a repository.